A developer at a construction software consultancy is sketching an agent that will answer Autodesk questions for site engineers. To write its instructions, she needs to know exactly which actions the agent will be able to call once it is connected to Autodesk's help material.

The Autodesk Product Help MCP Server, offered through the Autodesk Product Help plugin on the Claude marketplace, provides two tools. A tool here is a named action that the server makes available to an AI agent. The two are:

```
get_available_products
search_help_content
```

Going by their names, `get_available_products` concerns which products are available and `search_help_content` concerns searching the help material. The marketplace listing describes the server as read-only and says it covers 110+ products. She can plan her agent's instructions around these two identifiers.